The core insight of Anthropic's "Improving frontend design through Skills" (November 12, 2025) is to think about frontend design the way a frontend engineer would. Anthropic says that the more a developer can map aesthetic improvements to implementable frontend code, the better Claude can execute. Using this insight, Anthropic identified several areas where targeted prompting works well: typography, animations, background effects and themes. All of them translate cleanly to code that Claude can write.